An estimator at a shop with no schedule file to hand must get a quote out today. She still needs a lead time on it.

When no planning or schedule export is available, the quote-build skill in Anthropic's Claude for Manufacturing plugin tells Claude to give a stated lead time with an explicit caveat. Its sample text is:

> "Lead time quoted at 8 weeks from receipt of order, based on the routing and normal material lead time. **This has not been checked against current shop load** — no schedule export was available. Confirm with scheduling before release."

The omission must never be silent. The skill's reason is that a quote with no date caveat reads as a date that was checked, which is the wrong impression to leave with an estimator about to commit to a customer.